`fallbacks: "default"` is the scalar form of the Claude API's beta parameter for server-side refusal fallback, which re-runs a declined request on another model. The scalar form needs the beta value `server-side-fallback-2026-07-01`. Its counterpart, the array form, lists models explicitly and takes either of two values.

| Form | Accepted `betas` values |
|---|---|
| `fallbacks: "default"` | `server-side-fallback-2026-07-01` |
| `fallbacks: [{ model: "claude-opus-4-8" }]` | `server-side-fallback-2026-06-01` or `server-side-fallback-2026-07-01` |

A `server-side-fallback-*` value outside these two makes the API return a 400 error.